The tokenizer in Claude Sonnet 5 (`claude-sonnet-5`) is new for the model. A tokenizer splits text into the tokens that a model processes, and this one produces approximately 30% more tokens for the same text. The 30% figure is an approximation: the exact increase depends on the content and on the shape of the workload sent to the Claude API.